**Vision across current Claude models**

Vision lets Claude read and analyze images that a developer sends to it through Claude Platform. A chart, a screenshot or a photograph can be the material that Claude works from. All current models accept image input alongside text, namely Claude Fable 5.2, Claude Opus 5.6, Claude Sonnet 5.6 and Claude Haiku 5.5, and these models produce text as output.